Anthropic's Enterprise AI Transformation Guide for Life Sciences gives several reasons why companies' readiness for AI lags behind their appetite for it. Among them, data is fragmented across discovery, development, and regulatory functions. The guide also says that scientists rightly question whether AI can meet the rigor their work requires.